To have Claude Code's PR Steward handle pull requests that another service's bot opens, the repository must be on github.com and the bot must be listed. Pull requests from bots on GitHub Enterprise Server, and ones opened by `claude[bot]`, are left for you to fix when checks fail. The list of bots lives in the `steward:` block of `.claude/skills/steward/SKILL.md` in the repository.